Staff at a catering company see the same banner, "expert check failed", whenever their menu-costing agent cannot get a second opinion. The developer wants three distinct messages: too slow, too busy, and wrong setup.

The agent runs on Claude's advisor tool (Messages API beta, header `advisor-tool-2026-03-01`). An executor model does the costing, and a server-side sub-inference on the advisor model supplies guidance. When that fails, `advisor_tool_result` holds an `advisor_tool_result_error`, and three of its `error_code` values line up with the banners:

- `execution_time_exceeded`: the advisor sub-inference timed out.
- `overloaded`: the advisor sub-inference ran into capacity limits.
- `model_not_found`: the advisor named in the tool's `model` field is not available.

Being rate-limited is reported separately as `too_many_requests`, so it should not share the "too busy" branch by accident. The costing still completes in each case, since the executor proceeds without further advice.